A board treasurer for a community food bank asks a pointed question at a meeting: staff have been using Claude for months, so why does it feel as if none of the effort is adding up? She has heard that other organizations get far more out of it and would like to know what they do differently.

One answer comes from Anthropic's webinar "Claude for Nonprofits: Moving Your Workflow Beyond Chat". It claims that the teams "getting outsized value have moved at least one workflow past chat." The bar in that claim is a single workflow, not all of them. Among its learning goals, the webinar lists explaining why work in chat doesn't compound and what changes the moment a team adds a Project, Skill or Connector. It notes that teams staying in chat start every conversation from zero. The treasurer can watch the session on demand.